A frontend developer has just joined a retail company and is new to its monitoring platform. She plans to investigate problems with Claude and asks whether the add-on gives Claude only the data, or reference material to read as well.

The Coralogix plugin in the Claude marketplace includes both. Among its 16 tools, four are for reading documentation and guidelines, and each name starts with `read_`:

```
read_dataprime_intro_docs_v1
read_metrics_guidelines_v1
read_rum_log_intro_docs_v1
read_rum_sdk_docs_v1
```

Three of the four have `docs` in the name, and `read_metrics_guidelines_v1` is the one named for guidelines. They sit alongside the plugin's data tools, such as `get_logs_v1`, `get_traces_v1` and `metrics__range_query_v1`. The listing says the plugin as a whole enables Claude to work with a team's Coralogix logs, metrics and traces, so the developer can explore and debug issues through natural language.